**Design note: reusing the fraud-review shape for a support agent**

*Goal.* Build a support agent on Claude Managed Agents that works over ticket records, starting from the Claude Cookbook's MongoDB Atlas fraud-review recipe (Python). The recipe's patterns are vertical-agnostic: with a different collection and different tools, the same shape serves a support, research or operations agent.

*What changes.* The recipe opens its collection like this:

```python
mongo = MongoClient(os.environ["MONGO_URI"])
db = mongo["fraud_review_demo"]
coll = db["transactions"]
```

We point these names at our ticket data and replace the fraud tools with support tools.

*Retrieval stays.* Four patterns carry over into the agent's custom tools. `$vectorSearch` handles semantic lookup, `$search` handles full-text lookup, `$rankFusion` merges those two using reciprocal rank fusion (RRF), and `$graphLookup` traverses relationships as a graph. They all operate on the documents the agent also reads, writes and persists its decisions to, so no second copy of the tickets is required for search.

*The trust boundary stays.* Managed Agents runs the agent loop and sandbox on Anthropic's side, and our application owns the path to MongoDB. The `MongoClient` above therefore belongs to our application. The database credential is never placed in the agent context or the sandbox.

*The human pause stays.* Managed Agents has a native gate, `requires_action`, that pauses an agent for a person. The fraud agent reasons over retrieved data, stops at that gate on risky calls, and writes its verdict back. Our version follows the same sequence, with our team deciding which support actions count as risky.